A wedding-planning app has forty agent definitions that each name `claude-opus-5-6`. Ahead of a move to Amazon Bedrock, a developer starts writing a script to rewrite every model name into the cloud's own format.

The script isn't needed. On a self-hosted Claude Managed Agents server, agents always name models by their Claude API IDs, and the server translates the ID for the inference provider, which is the service that receives the model calls. An agent definition therefore works unchanged under any provider that serves that model, and all forty can keep `claude-opus-5-6`.

Two checks remain for the developer. A model that is newer than the server's release might need to be added to the server's settings. Also, some tools and agent settings depend on the provider, so feature support for Amazon Bedrock should be confirmed before the team commits to it.